A shared Enterprise Grid channel, meaning one Slack channel shared across several workspaces of a Grid, can have Claude on for a reason that one workspace's data doesn't show. Claude can be on because it's turned on for the same channel under another workspace. An audit with the Claude Tag API, a beta for Claude Enterprise organizations only, therefore can't treat a single read of the channel as proof that Claude is off in it.